# Postmortem template: a custom tool ran when it should not have (Managed Agents, C#)

Imagine a C# client for Claude Managed Agents (beta) with a custom tool, `restart_service`, that fired unexpectedly. Custom tools execute in the client, so the review covers the event loop. Three causes are worth checking.

**Did it run at approval time?** For a call with permission `"ask"`, the approval doesn't start the tool. The client stores the call by `call.ID`, sends its confirmation and waits for the echo. An echo without `ProcessedAt` is only queued and can still be dropped.

```csharp
case BetaManagedAgentsUserToolConfirmationEvent echo when echo.ProcessedAt != null:
    if (approved.Remove(echo.ToolUseID, out var confirmed) && echo.Result == "allow") await Run(confirmed);
    break;
```

Here `approved` is the dictionary of stored calls, and `Run` executes a call and sends its result.

**Did the call already have a result?** The server's result can appear in the stream ahead of the call that it belongs to. A `HashSet<string>` named `closed` records answered IDs, and the call handler skips them.

```csharp
case BetaManagedAgentsUserCustomToolResultEvent result:
    approved.Remove(result.CustomToolUseID);
    closed.Add(result.CustomToolUseID);
    break;
case BetaManagedAgentsAgentCustomToolUseEvent call when !closed.Contains(call.ID):
    // branch on the permission
    break;
```

Removing the ID from `approved` also keeps a later echo from starting the call.

**Did a default branch run it?** Code such as `if (permission != "ask") await Run(call);` executes denied calls and calls with unrecognized permissions. Only `"allow"` means immediate execution. `"deny"` needs no reply, because the server answers it. Anything else should halt the client:

```csharp
throw new InvalidOperationException($"Not running {call.ID}: its permission is '{permission}'");
```